**Q: I keep my app's data in MongoDB Atlas. Is there a way to work with it from inside Claude?**

Yes. The Claude marketplace lists a plugin called MongoDB Atlas, summarized as "Manage MongoDB Atlas resources and read & write cluster data." It covers two kinds of work directly through Claude. One is administering Atlas resources such as clusters, database users and IP access lists. The other is handling the data stored in a cluster, both reading it and writing to it. The plugin's marketplace page, at claude.com/marketplace/plugins/mongodb-atlas, has an "Add to Claude" link.